Origin, a Claude marketplace plugin for seeing AI agent activity across an endpoint fleet, names four use cases in its listing. Users can investigate suspicious sessions, audit AI usage for compliance, hunt shadow AI, or build adoption reports. The plugin connects Claude to live endpoint telemetry, according to the same listing.